Choosing a chart for a company profile slide depends on what the data shows. A pie with percentages suits product mix, and horizontal bars suit a breakdown by geography. Columns serve financial comparisons, lines serve one year of daily stock prices, and either lines or columns can carry revenue trends across multiple years. This mapping is the one Claude follows under fsi-strip-profile, the investment banking strip profile skill in the investment-banking plugin of Anthropic's anthropics/financial-services GitHub repository.